**I just created a Claude batch and `results_url` came back null. Did something fail?**

Nothing failed; that is the normal state of a new batch. The Message Batches API works asynchronously, so the create call returns a Message Batch object describing work that is still under way. It has `type: "message_batch"`, an `id`, and a `processing_status` of `in_progress`. The relevant fields look like this (request counts omitted):

```json
{
  "id": "msgbatch_01HkcTjaV5uDC8jWR4ZsDV8d",
  "type": "message_batch",
  "processing_status": "in_progress",
  "ended_at": null,
  "created_at": "2024-09-24T18:37:24.100435Z",
  "expires_at": "2024-09-25T18:37:24.100435Z",
  "cancel_initiated_at": null,
  "results_url": null
}
```

`ended_at`, `cancel_initiated_at` and `results_url` all begin as `null`, and `expires_at` falls 24 hours after `created_at`. Keep the `id` for polling until `processing_status` becomes `ended`.